**Q: So a drug's mechanism of action in the clinical-trial-protocol skill is built upward from the molecular target to the clinical benefit. Have I got that right?**

Yes, that is the order used in Section 6.1 of the clinical-trial-protocol skill in Anthropic's anthropics/healthcare repository. The description starts with the biological target, which may be a receptor, enzyme, pathway or cell type, and the drug-target interaction, such as agonist, antagonist or inhibitor. It continues through downstream cellular effects (intracellular signaling, gene expression changes, metabolic effects) and tissue-level effects, and arrives at clinical effects.

Two more elements complete it. The protocol explains why the mechanism is relevant to the disease by connecting it to the pathophysiology, and it cites supporting preclinical and clinical data.